**The server is listed in the Anthropic Directory and I added it with `claude mcp add`, so I assume Anthropic scans its skills for me?**

That assumption is wrong. Directory servers added to Claude Code with `claude mcp add` don't get their skills scanned. Anthropic scans MCP skills from two kinds of connectors: third-party Directory connectors added on claude.ai, and custom connectors in Enterprise organizations that keep security scanning on. Even those load unscanned in some organizations. Skills from all other connectors and servers aren't scanned.

This matters because a skill can direct Claude to run code, and a server can change its skills at any time. Add only MCP servers you trust.